An apartment-hunting assistant keeps only the last twenty messages of each chat. Early on, Claude requested a slow neighborhood report. By the time the report was ready, the request for it had scrolled out of that window, and delivery failed.

In the Claude Messages API, a late result (a `tool_result` that follows an async call's first, running result) depends on the call and its results still being in `messages`. Trimming the history can remove them, and so can dropping the messages before a `compaction` block. The request then gets a 400 error containing ``unexpected `tool_use_id` found in `tool_result` blocks``.

If the app stored the full chat, restore the missing messages from that copy, making sure they include the call and its results. Otherwise, drop every result of that call. Claude then lacks the report unless a later tool call, such as a status check, returns it.